Whether to replace a model with a newly released one is a call made by the machine learning engineer who owns the problem area. That engineer has a comparison of accuracy and cost between the new and current models, usually produced within a day of the release by running the new model on golden datasets of labeled examples and on a holdout set kept out of tuning. This is how the automated suite at Doppel, the phishing defense company, works in Anthropic's case study.